# Worked example: which auto-compact window applies in Claude Code?

The auto-compact window is how full the context gets before Claude Code compacts the conversation automatically. Suppose a developer's `~/.claude/settings.json` contains:

```json
{
  "autoCompactWindow": 500000
}
```

**Case 1: only the setting.** The window is 500,000 tokens, unless the model's context window is smaller, in which case Claude Code caps it there. The lowest permitted value is `100000`, and the key may live in any settings file. Had she left it unset, Claude Code would have picked a window tuned for her model.

**Case 2: a flag at launch.** She passes a size to `--autocompact`. That size outranks `autoCompactWindow`, but for this session only.

**Case 3: a flag plus a variable.** Her shell also sets `CLAUDE_CODE_AUTO_COMPACT_WINDOW`. The environment variable beats both the flag and the setting, except when Claude Code ignores the variable's value.

**Case 4: a per-model choice.** With no flag or variable in play, she runs `/autocompact`, and Claude Code saves a window for the current model under `modelSettings`. Where that entry and `autoCompactWindow` share a file, the entry takes precedence for that model. Choosing a size in the **Auto-compact window** row of `/config` during a terminal session also saves to `modelSettings`, on Claude Code v2.1.334 or later.

**Case 5: compaction disabled.** She starts a session with the `DISABLE_AUTO_COMPACT` environment variable, which turns auto-compact off for that session. Setting `autoCompactEnabled` to `true` can't override it. The rule is symmetric: when `autoCompactEnabled` is `false`, the variable can't re-enable compaction either.